While testing an admin console for an education startup, a developer triggers an action in the company's Claude organization, queries for it two seconds later and gets nothing. Her product manager also asks whether the console could one day show events from several years back.

Both questions have fixed answers in the Compliance API's Activity Feed. Activities are queryable within 1 minute of occurring, so an empty result after two seconds is not a bug; her test should allow the full minute. Security posture activities can take longer than that. Activities are then retained for 6 years, which sets how far back the console can query the feed.

These figures apply whether the client polls by time window or reads incrementally with a cursor. The history also starts only when the Compliance API is first enabled for the organization, apart from Access Transparency events for enrolled organizations.